**Lab exercise: where does each Slack identifier go?**

This exercise covers the Claude Tag API, a beta for Claude Enterprise organizations. Every Slack channel and workspace carries two IDs: Slack's own, and the `id` that the API issues. The names `slack_channel_id` and `slack_workspace_id` hold Slack's own ID as query parameters, and the API-issued `id` in request bodies and responses.

**Task.** Name each value and say where it fits.

1. `C0AB12CD3`
2. A value starting with `slch_`
3. `E0XY98ZW7`
4. A value starting with `slws_`
5. `T0ab12cd3`
6. `G` followed by 40 capital letters

**Answers.**

1. Slack's own channel ID, a kind that starts with `C` or `G`. It suits the `slack_channel_id` query parameter and appears in `slack.channel_id`.
2. The API's channel ID. It is `id` on a channel and `slack_channel_id` in bodies and responses. Sent where Slack's ID is expected, it returns `400` for its wrong first letter.
3. Slack's own workspace ID for an Enterprise Grid. Other workspaces start with `T`. Both kinds suit the `slack_workspace_id` query parameter and appear in `slack.workspace_id`. Slack's API calls a workspace a team, so this kind of ID is the team ID.
4. The API's workspace ID, which is `id` on a workspace and `slack_workspace_id` in bodies and responses.
5. Rejected with `400`. After the first letter, Slack's own ID may contain only capital letters and digits.
6. Rejected with `400`, because 41 characters exceeds the limit of 32.

**Follow-up.** Where does Slack's own ID sit in a body or a response? It is always under `slack`, and in a request body the same three `400` checks apply to it as in a query parameter.